How many tools with schema-enforced inputs fit in a single request? For Claude Sonnet 5.6 and Claude Opus 5.6, the answer is up to 256. A catalog of 300 tools therefore cannot all be marked that way in one call to these models. The marking in question is `strict: true` on the tool definition, known as strict tool use and part of structured outputs in the Claude API.